Setting `stream` to `true` in a call to `client.messages.create()` switches the Anthropic TypeScript SDK to a streamed response, delivered over Server-Sent Events (SSE). The awaited result is an async iterable of stream events from the Claude API. A `for await` loop consumes it, and the example logs the `type` of each event:

```typescript
const client = new Anthropic();

const stream = await client.messages.create({
  max_tokens: 1024,
  messages: [{ role: "user", content: "Hello, Claude" }],
  model: "claude-opus-5-6",
  stream: true
});
for await (const messageStreamEvent of stream) {
  console.log(messageStreamEvent.type);
}
```